**Which kind of GitLab token to create**

At a university research lab, Chen keeps the list of the lab's Claude plugins in one GitLab project and the code for two of them in other projects on the same host. The lab's Owner has asked him for a token, and he is unsure whether it must be tied to his own account.

For organization plugin sync on claude.ai, a personal, group, or project access token all work. What matters is reach: the token has to read the marketplace project, which lists the plugins, and any plugin source projects on the same host. Chen's token must therefore cover all three projects.

Order matters too. He creates the token in GitLab first, and the Owner then adds the GitLab configuration that holds it at **Organization settings > Git providers**. GitLab configurations are in public beta.